The manager of a corporate training program wants arrival and departure times for every attendee of a Zoom session, and her developer looks for a model to follow. The partner-built Zoom plugin in anthropics/knowledge-work-plugins has one in its meeting-events webhook example. On `meeting.participant_joined`, it reads `payload.object.participant` and adds a record with `user_id`, `user_name`, `email`, `join_time` and status `in_meeting` to the meeting's stored `state`. On `meeting.participant_left`, it finds the person by `user_id`, then sets `leave_time` and changes the status to `left`.

```javascript
// meeting.participant_joined
state.participants.push({
  user_id: participant.user_id,
  user_name: participant.user_name,
  email: participant.email,
  join_time: participant.join_time,
  status: 'in_meeting'
});

// meeting.participant_left
const p = state.participants.find(p => p.user_id === participant.user_id);
if (p) {
  p.leave_time = participant.leave_time;
  p.status = 'left';
}
```